**Signed in, but the new rules don't show up**

A platform lead at a game studio moves her team from an older access route to centrally managed settings. One developer signs in successfully, yet none of the new restrictions appear in his sessions.

The cause can be a leftover sign-in. On a computer with no managed settings, a developer who signs in to the organization in Claude Code while still signed in to a Claude apps gateway keeps his sessions on that gateway, and the Enterprise Admin Console settings don't apply. The sign-in prints `Claude Code still uses the gateway at`. To confirm, she asks him to run `/status` in Claude Code, which shows a session that follows a gateway's own settings as `Cloud gateway`.

The switch named **Allow sign-in from Claude Code in terminals and IDEs** doesn't stop such a session. What limits this case is `forceLoginOrgUUID` in the computer's managed settings.